A sell-side teaser can give away the company it describes even when nobody intends it to. To prevent that, revenue appears as a range if the sector is small, and headcount is omitted if it is too distinctive. A region like "Midwest" or "Southeast US" stands in for any specific city. Company, brand and product names stay out, as do named customers or partners and any logos, screenshots or identifiable imagery. Together these rules are the anonymization check in the teaser skill of the Investment Banking plugin, part of Anthropic's anthropics/financial-services repository.